**`/readyz` and `/healthz` in a Postgres outage**

`/readyz` is the Claude apps gateway's readiness endpoint, and by default it reports not-ready as soon as Postgres is unreachable. Every replica therefore fails its readiness check at once. Where traffic only reaches replicas that pass the check, all traffic fails until Postgres recovers, including inference the gateway could still serve. `/healthz`, the liveness endpoint, keeps passing throughout the outage.